**Q: Max number of images per request to Claude on Vertex AI? And the file size cap?**

According to the Claude Academy course on Claude with Google Cloud's Vertex AI, one request can include up to 100 images, and each image can be at most 10MB.

Two details affect how you count. The 100-image limit applies across all messages in the request, not per message, so images in earlier turns count toward the total when those turns are part of the same request. The 10MB limit is measured after base64 encoding, the text encoding used to embed the image in the message. Check the size of the encoded data rather than the size of the file on disk.